**I'm new here. IT gave me a gateway address for Claude, but nothing was pushed to my laptop. Where do I type it into the Claude desktop app?**

The Claude desktop app takes its routing to an LLM gateway (the proxy your organization runs in front of the model provider) from its third-party inference configuration. When your organization hasn't deployed that configuration, you can fill it in yourself:

1. Select **Help > Troubleshooting > Enable Developer Mode**. The app restarts, and a **Developer** menu is added.
2. Choose **Developer > Configure Third-Party Inference**.
3. Enter the gateway base URL, along with the credential and the remaining fields.

If you can't find the **Developer** menu, step 1 is the one that adds it.